No line of code can say whether a bedtime story is charming, so the developer of a children's storytelling app built on Claude has written scoring criteria and handed them to a model that rates each story. The averages look sensible, and the developer is ready to freeze the criteria. The editorial lead, who will use the scores to approve releases, has not read a single rated story.

This setup is an eval with a model judge: an LLM grades each output against a rubric, the written criteria. Such judges are usually reasonable, but they can be gamed and can latch onto surface features. Before the rubric is locked in, the person relying on the eval should always see examples the judge has graded. The developer gives the editorial lead stories alongside their grades and finalizes the rubric only after she agrees that the grades measure the right thing.